**Annotated reading: a weather tool and the block that calls it**

Two JSON objects sit on either side of a client tool call in the Claude Messages API. The developer writes the first and places it in the request's top-level `tools` parameter:

```json
{
  "name": "get_weather",
  "description": "Get the current weather in a given location",
  "input_schema": {
    "type": "object",
    "properties": {
      "location": {
        "type": "string",
        "description": "The city and state, e.g. San Francisco, CA"
      },
      "unit": {
        "type": "string",
        "enum": ["celsius", "fahrenheit"],
        "description": "The unit of temperature, either 'celsius' or 'fahrenheit'"
      }
    },
    "required": ["location"]
  }
}
```

The `name` has to fit `^[a-zA-Z0-9_-]{1,128}$`. The `description` is plain text covering what the tool does, when to use it and how it behaves. The `input_schema` is a JSON Schema object for the parameters. Here both properties carry descriptions of their own, and only `location` is mandatory, since `unit` is absent from `required`.

Optional parameters such as `unit`, along with nested objects and format-sensitive inputs, are the cases where an `input_examples` field is worth considering. It holds an array of sample inputs, and each must validate against the schema:

```json
"input_examples": [
  { "location": "Boston, MA" },
  { "location": "Austin, TX", "unit": "celsius" }
]
```

The second object comes from the model. A response that calls the tool ends with `stop_reason` set to `tool_use` and contains at least one block of this shape:

```json
{
  "type": "tool_use",
  "id": "toolu_01A09q90qw90lq917835lq9",
  "name": "get_weather",
  "input": { "location": "San Francisco, CA" }
}
```

Its `id` uniquely identifies this block, `name` says which tool is being used, and `input` is the object of arguments.